**Continuing a Claude API conversation with `drop_block`**

*I got the 400 saying a thinking block is bound to a different conversation. I'd rather not pick blocks out of the history by hand. Is there a setting I can flip for one retry?*

A beta setting exists, but it isn't a one-time switch. Send the `thinking-binding-controls-2026-08-01` beta header and set `thinking.block_binding.prefix_mismatch_behavior` to `"drop_block"`:

```json
{
  "thinking": {
    "type": "adaptive",
    "block_binding": {"prefix_mismatch_behavior": "drop_block"}
  }
}
```

Include both the header and the field on the retry, and keep including them on every later request in that conversation. The example uses adaptive thinking, which is the only thinking type that `block_binding` works with on Claude Sonnet 5.5 and Claude Haiku 5.5.